**Would the sandbox still reach `1.1.1.1` after the upgrade?**

Ahead of upgrading self-hosted Claude Managed Agents on Kubernetes in `closed` or `gateway` egress mode, verify that addresses such as `1.1.1.1` (TCP 53, 80, 443) are blocked, because an open one stops sandboxes from starting. Choose a running sandbox pod that no session has run a command in, and probe every address and port listed for the mode. The good outcome is `kubectl` reporting just an exit code. Seeing `reachable` predicts a failed startup check, while complaints about the pod or the tool leave the question unanswered. The probe uses `nc`:

```bash
kubectl -n cma exec <pod-name> -c worker -- nc -z -w 3 <address> <port> && echo reachable
```